Having an Azure subscription and a newly created Foundry resource is not yet enough to send prompts to Claude on Microsoft Foundry. At that stage you hold only the level that stores security and billing settings. What the API actually calls is a model instance, and you get one by deploying a Claude model inside the resource. These instances are called deployments, and a single resource can contain one of them or several.